`anthropic-workspace-id` is optional when a Developer API key is scoped to one workspace: Claude API requests made with that key succeed in its workspace with no such header. Sending it is allowed on one condition, which is that the value names the key's own workspace. Any other workspace lies outside the key's reach, and the Claude API responds with a 404 `not_found_error`.